**Q: Our scanner confirmed a bug and Claude drafted a fix. Should I write a test first, or is that overkill for a security patch?**

Write the test first. Anthropic's guide "Using LLMs to secure source code" (May 27, 2026) recommends treating a security patch as test-driven development. Before touching the vulnerable code, add a new test that fails against the code as it stands. Then implement the fix and confirm that the same test now passes and that nothing else breaks. The guide gives two reasons for the extra step. A fix with no test behind it can silently regress later, and without the test it can be hard to prove after the fact that the bug was real.